**Block automatic updates** is a Claude for Government setting that stops Claude Desktop from downloading and installing updates automatically. It applies to Claude Desktop on macOS and Windows and is off by default. Administrators find it on the **Config** page of the admin portal, and they should turn it on only if their organization distributes Claude Desktop updates itself.